A turn-scoped reminder is a Messages API `role: "system"` message with `clear_at: "next_user_message"`, available in beta with the header `mid-conversation-system-clear-at-2026-08-21`. When it is repeated in a tool loop, every earlier copy should be left where it is in `messages`. The model sees only the copies positioned after the last user message, so the reminder never piles up in what the model reads.